**Is `docker compose up -d --force-recreate` zero-downtime for a Claude Enterprise MCP tunnel? I've been telling my team nobody will notice.**

The standard Docker Compose redeploy has a gap. It stops the tunnel client and then recreates both the proxy and tunnel client containers, and the host takes no new requests until two things have happened: the open calls have ended, and the new tunnel client has connected. A stopping tunnel client gives open calls up to 60 seconds to end.

To keep a single host serving, use the separate no-gap procedure instead. It starts a second Compose project from the same directory before you stop the first, and it works only when certain conditions hold, such as the tunnel being below its tunnel client limit. If they don't hold, deploy with the gap.